**The organization that holds user profiles for Bedrock, Google-managed Google Cloud, and Foundry**

Amazon Bedrock, Claude Models on Google Cloud (Google managed), and Microsoft Foundry share one arrangement for user profiles, which attribute requests to end customers. You create the profiles in an Anthropic organization on another platform, usually the Claude API. That organization's credentials are only for managing user profiles. Requests to Claude continue to authenticate with your cloud platform's credentials.